Entry format for the IP allowlist (beta) of a Claude Platform or Claude Enterprise organization covers both IP versions. An entry is either one address or a CIDR range:

```
203.0.113.5
203.0.113.0/24
2001:db8::/32
```

The first line is a single IPv4 address, the second an IPv4 range, and the third an IPv6 range. Only public addresses belong on the list, meaning those your traffic leaves your network from. A private range such as `10.0.0.0/8` should be left off.